**`allowManagedDomainsOnly` in the TypeScript Agent SDK**

`allowManagedDomainsOnly` is a boolean field of `SandboxNetworkConfig`, the sandbox network type in the TypeScript Agent SDK, with a default of `false`. It is a managed-settings-only field, and from the SDK you pass it through the `managedSettings` option. Once it is set in managed settings, only the `allowedDomains` entries and `WebFetch(domain:...)` allow rules that come from managed settings are honored. Allow entries from user, project or local settings are ignored.

```typescript
allowManagedDomainsOnly?: boolean;
```